**Our firm has its own way of doing analysis. Do we need an engineer to adapt the Cowork financial services plugins?**

No. The plugins are meant as starting points, and they consist of Markdown and JSON files, so customizing them takes no code and no infrastructure. You edit the plugin files directly to fit how your firm works. In the skill files, you can add your firm's terminology, processes, and formatting standards. You can swap MCP connectors, or add new ones, so that they point at the data providers you actually use. Workflow instructions can also be adjusted to reflect how your team carries out its analysis.